**Q: Do I have to read Claude's text to figure out whether it wants a tool or is finished?**

There is a field for that. A Claude Messages API response includes `stop_reason`, and its value is `tool_use` when Claude is requesting a tool call. Your code can branch on that value directly. With the Anthropic Python SDK, a tool loop uses this condition:

```python
while response.stop_reason == "tool_use":
```

In the Claude Cookbook weather example on Claude Sonnet 5.5 with adaptive thinking, the first response stopped with `tool_use` because the model wanted the weather for Paris. After the tool result was sent, the follow-up response contained the final recommendation and had the `stop_reason` `end_turn`. That value failed the loop condition, so the loop ended. The first response also contained a text block, so the presence of text did not signal completion.